**Must I hand-write the agent loop for a long-running Claude agent?**

*I thought building an agent on Claude always meant coding my own tool loop and storing every turn somewhere. My agent is complicated and runs for a long time, so I'm dreading it.*

That describes the Messages API, but it isn't the only route. Claude Managed Agents is a prebuilt agent harness that runs on managed infrastructure, and it is the better fit of the two for complex, long-running agents. Anthropic runs the tool loop and the multiagent orchestration. State is handled by sessions, which keep the history and files for you. The Messages API remains best for single-turn responses and low-level control, where you write the loop and manage history yourself.